The commerce-evals skill (commerce-builder plugin, anthropics/commerce-agents) limits when a case may assert the agent's route, meaning `skill_loaded`, one named component, or `never_calls` on a presentation tool. A route is asserted only where it is the behavior: the read that a figure or a term must come from, in any round, or a write that must never happen. Elsewhere the case names an acceptable set:

```json
"calls_one_of": ["..."]
```

If a live run takes an unexpected route and answers correctly, the case is widened to the acceptable set and is not re-pinned to the route observed.